Voice mode in Claude accepts tasks as part of a spoken conversation. Anthropic's examples are making a presentation, writing a document and updating a spreadsheet. Once the request is made, the user does not have to fall silent: the conversation can go on while Claude carries out the work. Anthropic announced this capability on December 11, 2026, with beta status.